**Q: I'm using Claude to help with a Zoom integration on Linux. Is there anything in Anthropic's plugin repos that lists the Video SDK classes?**

There is. The Zoom plugin, a partner-built Claude plugin for planning, building and debugging Zoom integrations, lives in the anthropics/knowledge-work-plugins GitHub repository. Its video-sdk skill includes a file titled "Zoom Video SDK Linux - API Reference", at `partner-built/zoom-plugin/skills/video-sdk/linux/references/linux-reference.md`. That file lists the SDK's classes by category, with a short description for each. The categories include core SDK, raw data interfaces, virtual devices, senders, helpers, streaming, subsessions, file transfer and handlers. The file cites https://marketplacefront.zoom.us/sdk/custom/linux/ as the origin of its contents.